The Start tier is the rate limit tier on which new Claude Platform on AWS organizations are placed. Since sign-up always creates a new organization, this includes teams moving from an existing Anthropic organization. Check your rate limits before shifting production traffic over. If you need more, you can request higher limits in the Claude Console.